# How to Get a First Join Working with the Zoom Meeting SDK on Linux

These steps follow the Meeting SDK Linux preflight runbook from the Zoom plugin, a Claude plugin in Anthropic's knowledge-work-plugins repository.

**Step 1: Check the path.** Make sure that the app embeds the Meeting SDK on Linux and is more than a REST `join_url`. Begin with the default/full UI, and leave custom UI until joining and starting are stable. If the app runs through a wrapper platform (Web, React Native or Electron), it needs extra runtime and bridge checks.

**Step 2: Gather credentials.** The runbook requires:

- the Meeting SDK app credentials, meaning the Client ID and Secret
- a Meeting SDK signature/JWT generated on the backend
- the meeting identifiers, `meetingNumber` and password
- a ZAK, the credential used for host start flows, when needed

**Step 3: Put the calls in lifecycle order.** Initialize the SDK and register event handlers first. Authenticate the SDK session or token second. Only then join or start the meeting or webinar, using credentials that fit the role. Handling of in-meeting events and of network and media state updates is the fourth and last stage.

**Step 4: Run the three quick probes.** These are short tests of the result:

- Does init/auth succeed before any join/start attempt?
- Does the join/start flow complete once on the target platform without stale state?
- Do the core media controls for audio, video and share respond to the expected events?

The first probe matches the lifecycle order in Step 3, where initialization and authentication both precede the join or start.